No RSA and no passphrase: these two limits apply to the key of a certificate authority (CA) under one certificate option of a Claude Enterprise MCP tunnel. The option is **Your own CA**, which accepts ECDSA keys only. Anyone who hasn't created the CA yet has a direct recommendation to follow, which is to generate the new CA with ECDSA P-384, and under this option to leave the key without a passphrase.